**Q: I'm brand new to Claude Managed Agents. What are the main building blocks, and what order do I use them in to get something running?**

Four pieces make up the high-level architecture of Claude Managed Agents: agents, sessions, environments and vaults. Learn how those four fit together first, since the more specific topics build on them.

For a first working program, the minimal end-to-end code path has four steps in this order: agent -> environment -> session -> stream. You begin with the agent, set up the environment next, then start a session, and finish by streaming. Vaults, which hold credentials, belong to the architecture but are not one of the four steps in that minimal path.